**Can I get machine-readable results when validating a Claude Code plugin, and what do they contain?**

Run `claude plugin validate <path> --json` (Claude Code v2.1.259 or later), which writes one JSON object to stdout. Its top-level fields include:

- `success`: the same verdict as the exit code.
- `strict`: whether warnings were treated as errors.
- `target`: the resolved path that was validated.
- `manifest`: the manifest's own result, or `null` for a run without a manifest.
- `contents`: results for files with an error, warning or note, each naming its `file` and carrying `errors`, `warnings` and `notes` arrays.

For a directory holding both a marketplace file and a plugin manifest (validated together on v2.1.289 or later), `manifest` has the marketplace result, and the plugin's results go in `contents`.